Roster members in Claude Managed Agents multiagent sessions (beta) must not carry a `multiagent` field of their own. The roster is the list of agents that a coordinator agent can delegate to, and `multiagent` is the top-level field on `agents.create()` or `agents.update()` that declares it. Delegation is limited to one level, so an agent that is itself configured to delegate cannot be listed. This Python SDK call creates an agent that qualifies, since it omits the field:

```python
verifier = client.beta.agents.create(
    name="Verifier",
    description="Checks an extracted JSON file against its source document. Give it both paths.",
    model="claude-sonnet-5-6",
    system="Compare the file with its source and report mismatches.",
)
```